**Q: Cheapest honest way to learn what one completed task costs us on the Claude API today?**

Use history first, since it costs nothing. It comes in two forms.

The first is your usage and cost reports. They give you the dollars only. The denominator, meaning how many tasks that money paid for, has to come from you or from your application's logs.

The second is the `usage` objects your application has logged. Roll them up per task, not per request, and price the four token counts (regular input, cache writes, cache reads, output) each at its own rate from the pricing page.

A paid baseline run, which spends real API money, is the next option when history can't supply the number.